**Q: What does the Pull Request Review Crew actually leave on a pull request? And I heard it works outside GitHub Actions too, from a terminal. True?**

True. The Pull Request Review Crew runs in GitHub Actions or from the command line. It is a quickstart in Claude Quickstarts (GitHub repository anthropics/claude-quickstarts): a crew of agents on the Claude Agent SDK that reviews each pull request. The crew rates each change's risk and leaves one comment with its fixes. Those fixes have been checked by code, because every finding needs a failing test that the crew's code runs and every fix must pass it.